**Port 3100 and the two values behind it**

To see a web console at http://localhost:3100, the developer starts the dev server with `npm run dev`. Before that, `.env.local` has to exist as a copy of `.env.example`, with both `ANTHROPIC_API_KEY` and `EDGAR_IDENTITY` filled in, and `npm install` has to have been run inside the project folder. The full sequence, below, launches Anthropic's Research Desk workshop app for Claude Managed Agents.

```bash
git clone https://github.com/anthropics/cwc-workshops.git
cd cwc-workshops/research-desk
npm install
cp .env.example .env.local
npm run dev
```